**Q: Would I get a heads-up about how much Canva work the social-content-engine skill is about to do, or does it just go?**

The skill's worked example, in Anthropic's small-business plugin, has Claude show a generation budget first and ask whether to proceed. The budget lists the calendar rows that go through Canva, the candidates (alternative designs) per row, the total designs and the approximate API calls. For the sample HVAC company's July batch it reads:

```
Generation budget for this batch:
  Canva rows:          6
  Candidates per row:  3
  Total designs:       18
  API calls (approx):  ~90
```

The default is 3 candidates per row, so 6 rows make 18 designs and roughly 90 API calls. The owner says yes at the default, and the figure is locked at 3 for the session.